**Q: I heard there's a benchmark showing you can prompt away 11% of output tokens on the Claude API with no quality loss. Can I put that in my forecast?**

The number exists, but it isn't a benchmark result. One customer self-reported cutting output tokens by about 11% through output-token prompting, meaning prompt changes aimed at reducing the tokens Claude generates, with quality flat or up. That is a practitioner report from a single customer.

Cite it as an anecdote and base your forecast on your own measurement. Run the prompt change on your eval with the model you deploy, then compare output tokens and quality against repeat runs of the unchanged configuration. The experiment is especially worthwhile for latency-bound products, where streamed tokens are directly perceived latency.